`CreateAgent`, `GetAgent`, `ListAgents`, `UpdateAgent` and `ArchiveAgent` are the Agents IAM actions on Claude Platform on AWS. They authorize these routes:

| Action | Routes |
| --- | --- |
| `CreateAgent` | `POST /v1/agents` |
| `GetAgent` | `GET /v1/agents/{id}`, `GET /v1/agents/{id}/versions` |
| `ListAgents` | `GET /v1/agents` |
| `UpdateAgent` | `POST /v1/agents/{id}` |
| `ArchiveAgent` | `POST /v1/agents/{id}/archive` |

`GetAgent` is the only one of the five that covers two routes.